For work on websites, pages and blog posts from inside Claude, one marketplace plugin supplies five tools. Websites have two of them, create_website and list_websites. Pages have one, create_page. Blog posts have two, create_blog and publish_blog. All five come with the Lindo AI extension in the Claude marketplace, which also has five further tools for clients, website assignment, magic login links and credits.